**The GoDaddy Plugin in the Claude Marketplace**

The Claude marketplace on claude.com carries a listing for a GoDaddy plugin. The listing summarizes the plugin in one line: "Find domains, explore products, set up email, and manage your GoDaddy store — all from chat." These four activities cover both the first steps of a new business and the upkeep of an established one, and the listing addresses the two audiences separately.

The first audience is the person who has a business idea. According to the listing, such a person can begin with that idea, see which domains are available, and explore services for getting a small business running. The listing states that no account is required for this. When the person is ready to buy, they build a cart, and the payment is made on GoDaddy.com.

People who are already GoDaddy customers form the second audience. For them, the listing describes two uses of the plugin: managing a storefront that already exists, and setting up new mailboxes.

The plugin's functions are listed as named tools. Two of them concern domains, the subject that the listing's summary mentions first. One is `check_domain_availability` and the other is `suggest_domains`. Their names correspond to two questions that someone with a business idea may have: whether a particular domain is available, and what domains might suit the business.